The version list for a catering company's allergen-label plugin shows the same build twice, and the developer wants to remove the extra copy. His script had timed out while uploading and simply tried again.

Claude Platform's Plugins API offers no way to delete a single version, so the duplicate stays. It appeared because uploads through Create a plugin and Create a version are not idempotent. No endpoint accepts an `Idempotency-Key`, so the server can store a repeated upload as a second version with the same files.

The script needs a decision step between the failure and the resend. It should read the status and `error_code` of the failed response to tell whether the files were stored. A `413`, for example, means that request stored nothing, while a missing response means it might have been stored and must be checked first.